A developer on a recipe app is tidying Terraform files and removes the block for a skill, a published folder of files that the app's agent uses. The next plan ends in an error. A teammate had been planning a review script to catch accidental removals like this one.

The Anthropic Terraform provider already handles it through `deletion_protection`. While that argument is on, the provider stops with an error instead of destroying or replacing the resource. If a deleted resource block or `terraform destroy` would destroy a protected resource, the plan fails and nothing is destroyed.

Replacements are covered too. Some configuration changes replace a resource, and a plan that includes one fails while protection is on. For `anthropic_skill`, changing `display_name` is such a change, and replacing the skill deletes all of its versions. Restoring the removed block takes the skill's destruction out of the plan.